**Who does what: dividing credential work on a Claude Enterprise MCP tunnel**

Two roles keep an MCP tunnel in Claude Enterprise working. One is the Owner, meaning anyone who is an Owner or Primary Owner and works in claude.ai. The other is the operator, who runs the tunnel stack: the tunnel client, the proxy and the setup component. The division below applies when the setup component creates the certificates.

*The Owner's side.* Both kinds of token come from an Owner, who chooses each lifetime at creation. A connect token can last 90, 180, or 365 days and allows a tunnel client to connect and receive the requests sent to that tunnel. A setup token can last 1 or 7 days and authorizes the setup component to add, view, and revoke the tunnel's certificate authorities (CAs). Once setup is finished, revoking the setup token is also the Owner's job. A token is valid for a single tunnel, and one tunnel can hold up to 20 connect tokens and 20 setup tokens.

*The operator's side.* The proxy proves its identity to Anthropic with a server certificate that is valid for 90 days. A CA with a 5-year lifetime signs that certificate. With Helm, the chart schedules the server certificate's renewal. With Docker Compose, the operator has to schedule it.

*Shared tasks.* Two jobs need both people. To renew a connect token, the Owner issues a new one and the operator puts it in place of the old one. To replace the CA, the operator first needs a fresh setup token from the Owner.